Some failures in the Anthropic TypeScript SDK slip past code that checks only for `APIError`, the class covering failed connections and 4xx or 5xx responses. Suppose the SDK declines a non-streaming request because it would run too long: the failure originates in the SDK, and no API error response is involved. The error raised then belongs to the class one level above `APIError`, which explains why the narrower check misses it. That parent class is named `AnthropicError`.